"The command printed two fingerprints, so two is the full set," says a developer at a language-learning startup, ready to call a third certificate on the link to their lesson server an intrusion.

That conclusion comes too early. On a Claude Enterprise MCP tunnel, the proxy in the tunnel stack can be using an old certificate authority (CA) that the fingerprint command doesn't print. The printed output may therefore be an incomplete list of the CAs that belong on the tunnel.

The tunnel check has a step for this gap: with the Owner's help, the engineer adds any other CA that a proxy might still serve, taking its fingerprint from the team's records. The step matters because revoking a CA makes requests fail immediately on any install that still uses it.